**Two tickets landed on me this sprint: show live reasoning in our chat window, and make our backend bot smarter between tool calls. Does one Anthropic thinking example handle both?**

They map to two separate examples for thinking on Claude Platform, one per ticket.

For the chat window, use "Streaming thinking summaries". It displays a summary of Claude's thinking as it arrives, and then the answer. That text is a summary, not the raw thinking.

For the backend bot, use "Build an agent that thinks across tool calls". It builds a small inventory agent that reasons between tool calls and keeps its reasoning across turns. For that ticket, remember that thinking blocks must be stored and sent back during a tool loop.